**What goes at the top of the report that /triage-nda produces?**

Step 5 of the triage-nda skill, part of the Legal plugin in Anthropic's knowledge-work-plugins GitHub repository, tells Claude to output a structured "NDA Triage Report" for a non-disclosure agreement. Its header has six fields:

```
## NDA Triage Report

**Classification**: [GREEN / YELLOW / RED]
**Parties**: [party names]
**Type**: [Mutual / Unilateral (disclosing) / Unilateral (receiving)]
**Term**: [duration]
**Governing Law**: [jurisdiction]
**Review Basis**: [Playbook / Default Standards]
```

GREEN means standard approval, YELLOW means counsel review, and RED means full legal review. Review Basis records whether the screening used the organization's own NDA playbook or the default standards the skill applies when no playbook is configured.